**Headers of the Delete a Credential endpoint**

The Claude API's beta Delete a Credential endpoint (`DELETE /v1/vaults/{vault_id}/credentials/{credential_id}`) accepts three headers, and each one is optional:

- `anthropic-version`, a string.
- `anthropic-beta`, an array of `AnthropicBeta` values.
- `anthropic-workspace-id`, a string.

Of the three, only `anthropic-beta` is typed as an array; the version and workspace headers each hold a single string.